**Bash tool loop: who acts at each step**

The bash tool (`bash_20250124`) on the Claude API works as a loop in which Claude and the developer's application take turns.

1. Claude acts first, returning a `tool_use` block that holds a `command`.
2. The application runs that command in its bash session.
3. The application sends the output to Claude inside a `tool_result` block.
4. Claude acts again, either asking for a further command in the same session or replying with text.

The two middle steps belong entirely to the application.